Volunteers in a genealogy app ask question after question about the same scanned parish register, and the app resends the whole scan with each one. On self-hosted Claude Managed Agents, the Files API removes that repetition. The client uploads the image or document one time and afterwards refers to it by its ID. Whenever a message names that ID in an `image` or `document` block, the server includes the file in the session's model requests. The same ID serves later messages and other sessions, so a second volunteer's session can use the register with no new upload.

The Files API is in preview on self-hosted servers and works only after the operator provides a file store. Requests that upload or use a file must carry the `self-hosted-files-2026-12-09` beta, or the server returns a `400` error.